The cache-write multiplier sets how much more than regular input a developer pays to write tokens into the Claude API prompt cache. It depends on the cache duration: 1.25x input for the 5-minute duration and 2x input for the 1-hour duration. Anthropic publishes this multiplier structure on its pricing page, and a cost calculation should read the current values there, not rely on remembered ones.